**The final advisor call and durable deliverables**

The final call to Claude's advisor tool (`advisor_20260301`, beta in the Messages API) is the one an executor model makes to the stronger advisor model when it believes the task is complete. Anthropic's suggested coding prompt has the executor make its deliverable durable beforehand: write the file, save the result, commit the change. An advisor call takes time. If the session ends during it, a saved result persists and an unwritten one does not.